**Tool definitions after an async call (Claude Messages API)**

The definition in `tools` of a tool used for an async call must stay in every later request of the conversation. An async call is one first answered with a `tool_result` whose `status` is `"running"`, with the outcome sent later. The requirement continues even after the call has ended. A request that leaves the definition out returns a 400 error.